**Same name, opposite winners**

Lucía, a game developer, keeps her own `review` workflow and her own `tester` helper for Claude Code. Her studio's repository defines both names as well. She notices that her workflow runs, yet the helper behaves like the studio's version.

That is the expected ranking when the organization hasn't deployed a version through managed settings, which would override both. Her workflow is a skill, a markdown file of instructions, and Claude Code uses your personal skill over the project's skill of the same name. Her helper is a subagent, an isolated worker with its own context, and there the order flips: the project's subagent is used over your personal one.

Skills that arrive in a plugin, a package that distributes Claude Code features, avoid the clash. A plugin skill is prefixed with the plugin's name, so Lucía can use both it and her own.